The only safeguard in a maths-worksheet generator is a list of six forbidden commands. Anything else that Claude asks to run while typesetting the sheets goes straight to the shell.

For the Claude API bash tool (`bash_20250124`), a blocklist is not sufficient. The developer's code executes the commands, and they are untrusted model output, so the handler needs several layers:

1. Isolation: a container, a VM or a restricted user. Anthropic hosts no sandbox for this client-side tool.
2. An allowlist naming the executables that are permitted, here the typesetter and little else.
3. Rejection of the shell operators `&&`, `|`, `;`, `` ` `` and `$()`.
4. Timeouts and resource limits.
5. A log of every command.

A refused command goes back to Claude as a `tool_result` with the error text and `"is_error": true`.